Build scripts for a brewery's ordering portal assume the code lives at `/workspace/app`, but the GitHub repo is named `taproom-orders`. The developer has been telling the agent to move the folder as its first step.

Claude Managed Agents lets the session choose where a repo is cloned. The `github_repository` resource has an optional `mount_path` field that sets the clone location. Left out, it defaults to `/workspace/<repo-name>`, which is why the code showed up at `/workspace/taproom-orders`. Setting it removes the need for the move. In the TypeScript SDK:

```ts
resources: [
  {
    type: 'github_repository',
    url: 'https://github.com/owner/taproom-orders',
    authorization_token: process.env.GITHUB_TOKEN,
    mount_path: '/workspace/app',
  },
],
```

The array is passed to `client.beta.sessions.create`, and the clone happens at that path during session initialization, before the agent's first action.